**Checklist: reviewing the output of an overnight latency run**

Use this list after `/claude-api latency-optimize`, the claude-api skill's workflow for cutting time per completed task in a Claude API application, has worked while you were away.

**The repository**
- The application's files are the same as when you left. An unattended run makes and times its changes in a copy of the project, placed in a temporary directory that the session could already write to.
- No new branch was created for the experiments.
- Every change has arrived as a patch file, and the timing code is delivered in patch form too.

**The status of each change**
- Settings that were only being measured sit in a test runner or behind a flag.
- Any edit that lacks a measurement is treated as a proposal.
- If the project has no eval (a test of answer quality), all of the changes are proposals, however good the timings look, and those timings are marked "quality not checked".

**The platform facts the patches rely on**
- Statements about availability, parameters, headers, limits or prices come from a documentation page fetched during that session. These facts can change, so memory and the workflow's own static guide are not acceptable origins for them.
- Wherever the fetched page and the latency guide disagreed, the patch follows the fetched page.

A patch that uses a request header recalled from memory, for instance, fails the third group of checks until the current page has been fetched and compared.